A robotics engineer asks the help desk why Claude Desktop on his company Windows PC won't start a coding session in his Linux distribution. The technician, Marek, had added a registry value under the engineer's own user hive, and nothing changed.

Claude Desktop turns WSL sessions off by default on devices it detects as organization-managed, for example when `C:\Program Files\ClaudeCode\managed-settings.json` exists. A Windows registry policy turns them on, provided that Claude Desktop is v1.19367.0 or later:

```text
Key:   HKLM\SOFTWARE\Policies\Claude
Value: disableWslSessions
Data:  REG_SZ false   or   REG_DWORD 0
```

Marek's attempt failed because of the hive. A value under HKCU doesn't enable WSL sessions. It must go under HKLM, and writing there takes administrator privileges, so he redeploys it from an administrator account using either of the two data types.